An event-ticketing company has a sprint planned around one task: writing a client that can talk to a venue partner's remotely hosted tool server. The partner's server speaks the Model Context Protocol (MCP), and the company's assistant already sends its requests through the Claude Messages API.

The sprint can shrink. The MCP connector on Claude Platform connects to remote MCP servers from the Messages API without a separate MCP client. It is grouped with the server tools, the tools that run on Anthropic's infrastructure and need no handler code in the application. For the ticketing team, this means no client to build and maintain just to reach the partner's server.

The connector is meant for remote MCP servers. A team that prefers to build its own MCP client can still do so by following the Model Context Protocol's guide to building one.